**Troubleshooting: my key doesn't work with the Claude Enterprise Analytics API**

**Check the type of key.** A value starting with `sk-ant-admin01-...` is a Console Admin API key, and that type cannot call the Claude Enterprise Analytics API. The mix-up is easy to make because this API and the Claude Code Analytics API are both listed under the Admin API reference, although they are distinct. Organizations using both Claude Enterprise and the Claude Platform can hold both keys, each used with its matching API.

**Check the scope.** The credential needed is an Analytics API key, meaning an Enterprise Admin API key created in claude.ai that carries the `read:analytics` scope.

**Check who set it up and whether the API is on.** Nobody but the organization's primary owner can enable the Analytics API or create Analytics API keys. The owner goes to claude.ai/admin-settings/api-access (API under Organization settings) and switches on the Analytics API toggle. Under Keys, the owner clicks Create key, enters a name, picks `read:analytics`, and clicks Create. The secret shown at that point should be copied into a secrets manager.

**Check the URL and headers.** Endpoints sit beneath `https://api.anthropic.com/v1/organizations/analytics/`. A cURL call needs the key in `x-api-key` and must also send `anthropic-version`.

**The key works for analytics but not for members or invites.** That is expected. The `read:analytics` scope covers the Claude Enterprise Analytics API and the Usage and Cost Analytics API. Admin API endpoints such as members and invites require an Enterprise Admin API key to have other scopes.